"Will it run on the cloud account we already pay for?" Every prospect asks this of a two-person company that sells a meeting-minutes plugin, and the developer has been answering from memory.

The plugin uses Claude Fable 5.2, which is available on six platforms:

- Claude API
- Amazon Bedrock (bedrock-runtime)
- Claude Platform on AWS
- Microsoft Foundry
- Claude Models on Google Cloud (Google managed)
- Claude Models on Google Cloud (Anthropic managed)

A prospect on AWS therefore has two routes, a prospect on Google Cloud has two, and Microsoft Foundry and the Claude API add one each. For the plugin's setup screen, the model ID is `claude-fable-5-2` on five of the six. Amazon Bedrock (bedrock-runtime) is the exception and uses `global.anthropic.claude-fable-5-2`.